Dozens of places in a help-desk tool call Claude to tag incoming tickets, and each one repeats the same snippet that limits the wait to 30 seconds. A new hire forgot it once, and that call fell back to the 10-minute default that the Anthropic Java SDK applies to non-streaming requests.

Setting the limit on the client removes the repetition. The builder's `timeout` method takes a `java.time.Duration` and makes it the default for all method calls:

```java
import com.anthropic.client.AnthropicClient;
import com.anthropic.client.okhttp.AnthropicOkHttpClient;
import java.time.Duration;

AnthropicClient client = AnthropicOkHttpClient.builder()
    .fromEnv()
    .timeout(Duration.ofSeconds(30))
    .build();
```

Every call through this client now starts from 30 seconds. A whole-request limit like this also ends any stream that runs longer, which matters if the tool later streams replies. Individual calls can still pass their own timeout with `RequestOptions`.